**Two fixes for an answer squeezed out by thinking**

Lowering effort to `medium` is one remedy when Claude Sonnet 5 spends nearly its whole output on thinking and then breaks off partway through the answer. Enlarging the output limit is the other. The situation arises on long tasks at `high`, `xhigh` or `max` effort, where adaptive thinking and tool calls need spare capacity. The Claude API response reports `stop_reason: "max_tokens"`, which names the parameter that was set too tightly: `max_tokens`.